**Q: Sonnet 5.5 on Bedrock. Effort change in Claude Code: cache kept or not?**

That depends on your Claude Code version. On Amazon Bedrock, keeping the prompt cache when you change the effort level mid-session requires Claude Code v2.1.347 or later. The same minimum version applies on Google Cloud's Agent Platform and through a Claude apps gateway.

The requirement covers the models that can hold their cached context across an effort change: Fable 5.1 and later, Opus 5.5 and later, Sonnet 5.5 and later, and Haiku 5.5. If you set `CLAUDE_CODE_DISABLE_EXPERIMENTAL_BETAS` or your organization has a HIPAA configuration, the next request has no cache hits. On most other models, an effort change rereads the full history uncached.